**Q: AutoRFP.ai connector for Claude: one-line summary?**

The connector's Claude marketplace listing sums it up this way: "Search your RFP content library, check live project status, and draft with approved answers in Claude."

That line names three jobs. The first is search, meaning that you look through your library of content for RFPs (requests for proposal). The second is status, where you check how your live projects stand. The third is drafting, which draws on answers that your team has already approved. All three happen inside Claude, and using the connector requires an AutoRFP.ai account.